# Glossary: six terms for connecting Azure workloads to the Claude API

**Workload Identity Federation (WIF).** The arrangement in which a workload proves who it is with a JSON Web Token (JWT) from an identity provider and receives a short-lived Anthropic access token in return. For Azure workloads the provider is Microsoft Entra ID, and the setup has the same shape on every Azure platform.

**Managed identity.** The identity used by workloads on VMs, VM Scale Sets, App Service, Functions and Container Apps. The workload asks the platform's local token endpoint for an Entra-issued JWT. Inside Entra, a managed identity is only a service principal and has no app registration.

**Entra Workload Identity.** The path for Azure Kubernetes Service (AKS). It changes how the token is obtained and nothing else: the token shown to Anthropic still has the tenant-specific Entra issuer and the managed identity's object ID in `sub` and `oid`.

**Object (principal) ID.** The GUID that an Anthropic federation rule matches for a managed identity. It is listed on the Azure resource's **Identity** page. For a user-assigned identity, read it from the **Overview** page of the managed identity resource.

**Federation issuer.** The Anthropic record that registers the tenant's Entra issuer. It is one of three resources created on the Anthropic side, together with a service account and a federation rule.

**Federation rule.** The Anthropic resource that matches the claims of an incoming token. Whoever performs the setup needs permission in the Claude Console to create rules, issuers and service accounts for the Anthropic organization.